**`org_jit_toggled` in Claude Enterprise audit logs**

`org_jit_toggled` is the audit log event that Claude writes when JIT provisioning for the organization is toggled. Its `event_info` column, which holds the details specific to an event type, contains one field, `jit_provisioning_enabled`, showing whether the feature is enabled. The event has no entity type, so it isn't tied to an affected object such as an account or a project. It was added on 2024-09-04. Audit logs are available only to Enterprise organizations, where Organization Owners and Primary Owners can export them.